**Am I right that the Claude API reports back, separately for body and headers, where a vault credential's secret is being swapped in?**

Yes. The beta Claude API for vaults uses the `BetaManagedAgentsInjectionLocationResponse` object to report where in the outbound request a Managed Agents vault credential's secret value is substituted for its placeholder. It carries two booleans, one for each location.

The `body` boolean says whether the placeholder is substituted in the request body, and the `header` boolean says whether it is substituted in request header values. For example, this object describes a credential whose secret is substituted in both places:

```json
{
  "body": true,
  "header": true
}
```